Anthropic's guide "The Founder's Playbook: Building an AI-Native Startup" includes, in its chapter on the MVP (minimum viable product) stage, an exercise for founders whose results have stalled. The trigger is specific: the founder has completed three or more iteration cycles without meaningful movement toward their product-market fit benchmarks. In that situation, the guide recommends using Claude to run a diagnostic first and deciding what to do next only afterward.